**Who stops the agent from opening `chrome:` pages or local files through Claude's browser use tool?**

Your `navigate` handler does. The Claude API doesn't filter the URLs Claude opens with `browser_toolset_20260801`, so it has no way to reject one for you. Allow `http` and `https`, and answer anything else (`javascript:`, `file:`, `data:`, `chrome:`, and so on) with an error result. Get the scheme from a URL parser instead of comparing a string prefix. In Python:

```python
from urllib.parse import urlsplit

def scheme_allowed(url):
    return urlsplit(url).scheme in ("http", "https")
```

Run this check after handling the history keywords `"back"`, `"forward"`, and `"reload"`, and after treating a URL without a scheme as `https://`.